Before retrying a refused request on another Claude model, a genealogy research app tidies it up: it rewords the last user message and changes the `thinking` setting. It also passes along the refusal's token to save on cache costs. The response is a 400:

```text
fallback_credit_token: request body (including render-shaping fields such as tool_choice/thinking) does not match the original refused request
```

Fallback credit (beta, `fallback-credit-2026-07-01`) credits a retry for what the first model read from its cache, provided that the retry matches the refused request. A differing field, message or beta triggers this error, and `tool_choice` and `thinking` count.

The app has two options. It can restore the original message and `thinking` value and keep the token, or keep its edits and retry without the token. Logging both bodies and both `anthropic-beta` headers shows the difference; key order and whitespace don't matter.